A freelancer looks after two clients' Claude integrations, a PHP catering-menu writer and a Ruby tour-review summarizer. Each refers to the type of a message's body by a name nested under the message class, and neither name is found after upgrading.

For Claude API version `2026-10-21`, that type is called `MessageContentParam`, with `BetaMessageContentParam` as its beta counterpart, in both SDKs.

| SDK | Old name | New name |
| --- | --- | --- |
| PHP | `MessageParam\Content` | `MessageContentParam` |
| PHP | `BetaMessageParam\Content` | `BetaMessageContentParam` |
| Ruby v2 | `MessageParam::Content` | `MessageContentParam` |
| Ruby v2 | `BetaMessageParam::Content` | `BetaMessageContentParam` |

PHPStan annotations in the PHP project need the new name as well: `ContentShape` is now `MessageContentParamShape`. In Ruby, a system message is the exception, using `SystemMessageParam::Content` or `BetaSystemMessageParam::Content`.